Platform availability for Claude Fable 5, Anthropic's legacy Fable model, covers seven offerings:

- Claude API
- Amazon Bedrock
- Amazon Bedrock (bedrock-runtime)
- Claude Platform on AWS
- Claude Models on Google Cloud (Google managed)
- Claude Models on Google Cloud (Anthropic managed)
- Microsoft Foundry

Three of the seven are on AWS and two are on Google Cloud. Microsoft Foundry and the Claude API itself complete the count.